"Do we have to switch on both settings, or neither?" asks a developer on a birdwatching log. The app has three screens. The sighting form needs Claude's reply in fixed fields and has no tools. The map screen lets Claude call a pin-dropping function and then chat in ordinary prose. The trip summary does both jobs.

Claude's structured outputs consist of JSON outputs (`output_config.format`, which shapes the response) and strict tool use (`strict: true` on a tool, which guarantees schema validation on tool names and inputs). Neither one requires the other. The sighting form can send only `output_config.format`. The map screen can mark its tool strict and send no response schema. The trip summary can carry both in the same request.

For that combined request, the code should look at each block's type, since Claude might call the tool first (`tool_use`) or respond with the JSON (`text`).